A genealogy website is switching its Claude traffic to Amazon Bedrock's `bedrock-runtime` endpoint. Its developer inventories the scripts around the main app: one submits record summaries in bulk, one lists models for a dropdown, one pulls spending figures, and a prototype hands research jobs to a hosted agent.

None of those four carries over as written. The `bedrock-runtime` endpoint does not support these Claude API endpoints: Message Batches, Models, Admin, Compliance, and Usage and Cost. Claude Managed Agents is not supported there either.

The bulk script depends on Message Batches, the dropdown on Models, the spending report on Usage and Cost, and the prototype on Claude Managed Agents. The Messages API is supported, so the record summaries can be sent as ordinary Messages requests. The other three need a different design before the move.